A business student preparing a seminar on food delivery companies wants one example of a large firm that adopted AI coding tools, and she needs its basic profile first. Delivery Hero fits the brief. According to a Claude customer case study, Delivery Hero was founded in 2011 and operates in about 65 countries, where its local brands connect customers with restaurants, grocery stores and shops. The group processes over 11 million orders daily. The case study files Delivery Hero under the Claude Platform as a large company in the software industry, located in EMEA (Europe, the Middle East and Africa), with Google named as the partner. For her opening slide, the student can give the 2011 founding, the roughly 65 countries and the 11 million daily orders, crediting each figure to that case study.